"Covered," when attached to a Claude Code or Cowork feature in a Claude Enterprise organization with the HIPAA configuration applied, means only that the organization's Business Associate Agreement (BAA) with Anthropic applies to that feature. Members can then use it to process protected health information (PHI). The label does not settle whether the feature should be allowed. That choice, for a feature such as bypass permissions mode, remains with the organization.